A colleague pastes a link to Anthropic's application site into chat, and the developer of a bakery chain's internal shift-handover summarizer wonders which credentials to use. The tool runs on Claude Models on Google Cloud (Anthropic managed).

The site is the Verification Portal, where companies apply for Enterprise Frontier Safeguards (EFS, in beta). On Claude Models on Google Cloud (Anthropic managed), and likewise on Claude Platform on AWS, portal sign-in works only from the Claude Console. The path starts there:

1. Go to the Console's Grants or Programs page at https://platform.claude.com/settings/grants and click **Open Verification Portal**.
2. Sign in, find the **Enterprise Frontier Safeguards** card and click **Apply**.
3. Click **Start application** and follow the prompts.

For Google Cloud, he needs `roles/claude.admin` on the project whose Claude organization applies, which lets him open the Console from Google Cloud.